**Q: Quick check: Claude Code's Read tool used to give a short placeholder if a file hadn't changed since the last read. That's gone now and you get the actual file, yes?**

A: Yes, that's accurate. Claude Code 2.1.317 removed the Read tool's "file unchanged since your last Read" stub, the short message that stood in for the file on a repeat read. From that release, reading an unchanged file again with the Read tool returns the file's content.